**The scope of a project's tags**

A claude.ai project's tags, such as `cost_code` set to `CC-4410`, apply only to usage inside that project, and only in some Claude products. Some Claude Enterprise usage belongs to no project at all, so no project's tags count for it. The Claude Help Center article "Track spend by cost code with project tags" is the reference on the products. The Admin API for project tags is in beta.